The backlog of queued jobs at a genealogy site grows every weekend, as one workspace submits old letters for batch transcription. A developer sees `enqueued_batch_requests` in the list output of Claude's Rate Limits API, tries to lower it for that workspace, and receives a 400 error. The list endpoints can report limiter types that are readable but can't be set, and sending one to the Set Workspace Rate Limits endpoint is rejected.

On a `batch` group, the settable type is `requests_per_minute`, so the developer uses that with Admin API credentials. To remove the override later, the request sends `null`, and the workspace inherits the organization's value again:

```json
{"limits": [{"type": "requests_per_minute", "value": null}]}
```

Clearing works for any settable limiter type on any `model_group`, `web_search`, or `batch` group. Setting workspace limits is unavailable on Claude Platform on AWS.